**`addTool()` refuses a tool whose schema has `pattern`. So the Claude API bans it too?**

That doesn't follow from the error. The rejection comes from a local check in the Anthropic Java SDK, which `addTool()` on the beta `MessageCreateParams` builder runs by default on the schema derived from your class. The check is close to the API's supported subset of JSON Schema, yet the two differ: the local one rejects `pattern` and `default`, for example.

To let the API do the checking for one tool, pass `JsonSchemaLocalValidation.NO` alongside the class:

```java
import com.anthropic.core.JsonSchemaLocalValidation;
import com.anthropic.models.beta.messages.MessageCreateParams;
import com.anthropic.models.messages.Model;

MessageCreateParams.Builder builder = MessageCreateParams.builder()
    .model(Model.CLAUDE_OPUS_5_6)
    .maxTokens(2048)
    .addTool(GetWeather.class, JsonSchemaLocalValidation.NO)
    .addUserMessage("Is it hot in San Francisco?");
```

Replace `GetWeather` with your own tool class. The argument covers only that tool, and others added without it are still checked locally.